Analysts at a market research agency keep searching in a browser and pasting the results into Claude Desktop. Their administrator already has a Tavily account and wants to provide search centrally. Managed web search fits: in Claude Desktop v1.15962.0 (2026-06-25), the `managedMcpServers[].server` enum gained the value `"websearch"`, which works with Brave, Tavily, Exa or a custom provider.

`managedMcpServers` is the MDM key (plist or registry) for administrator-managed MCP servers. In JSON, for a local file or bootstrap remote configuration, the entry goes in `mcp.managedServers`:

```json
{
  "mcp": {
    "managedServers": [
      {
        "name": "Web search",
        "server": "websearch",
        "provider": "tavily",
        "headers": { "<header-name>": "<string>" }
      }
    ]
  }
}
```

`provider` accepts `brave`, `tavily`, `exa` or `custom`. One more field, the string `customUrl`, applies only when `provider` is `custom`, so this Tavily entry leaves it out.